**We built a custom role on our Enterprise plan for managing the connector listing. Will it do for requesting the sign-up review?**

**Answer:** It might not work, so don't count on it. On a Team or Enterprise plan, use an Owner or Primary owner of the claude.ai organization that owns the listing. The claude.ai Admin role is no substitute, because it can't manage listings.

That covers half of the requirement. To find the connector in the Claude Console and request the review for sign-up from your connector (beta), the same Claude account also needs the Admin role in the Console organization. One account has to hold both roles: Console Admin, plus a listing-managing role on claude.ai.